**Timeline: selected Claude Code changes, 2.1.238 to 2.1.241**

**2.1.238**
- Self-hosted runners gained `--defer-shutdown-max-min <minutes>`, which on SIGTERM keeps attached sessions served, parks what is left after that time and then exits. `--proxy-authorization-command` and `--proxy-authorization-file` were added for egress proxies needing a new `Proxy-Authorization` header per connection.
- Messages between sessions stopped failing quietly. A same-machine session that refuses inbound messages (for example `crossSessionInbound: "refuse"`) produces a "refused" report, and an inbox that drops messages through a rate limit or full queue notifies the sender.
- An accepted folder trust dialog became required, even under `claude -p`, for MCP `headersHelper` in a project `.mcp.json` and for inline MCP servers in project or `--add-dir` agent files. Helpers from a project `.mcp.json`, plugin or agent file lost inherited credential environment variables; user, managed and claude.ai-scope helpers moved to running from the Claude config directory.
- The `keybindingFlavor` setting appeared. Its `"readline"` value makes Ctrl+W delete to the previous whitespace, and the default `"classic"` stayed as it was.

**2.1.239**
- `"readline"` grew Bash word keys: Alt+F and Ctrl/Option+→ halt at a word's end, Alt+D deletes up to it, Ctrl+Y restores the text, and punctuation splits words.
- Bedrock, Vertex, Foundry and other previously excluded setups received the one-time fullscreen renderer offer, and fresh installs there began opening in fullscreen.
- `/claude-api upgrade` was added to migrate Python projects from `anthropic` 0.x to 1.x. The skill's Python reference was updated for 1.x, whose timeouts use `anthropic.Timeout`, not `httpx.Timeout`.

**2.1.240 and 2.1.241**
- Each release listed only bug fixes and reliability improvements.